The claude-cookbooks sample OOM (out-of-memory) runbook from Anthropic, `managed_agents/example_data/sre/runbooks/oom.md`, makes raising a container's memory limit conditional. Step 3 says to raise it if the limit is below the service's documented working set, meaning the memory the service needs. Its example is checkout-svc, which needs ~400Mi after the pricing cache warms, and it calls 512Mi "the standard next tier". Step 4 adds a constraint on the memory request:

```
requests.memory
```

That value must be kept at or below the new limit.